Knowing when a Zoom meeting has started or ended, when a participant has joined or left (participant_joined/left), or when a recording is finished (recording_completed) is a matter of meeting lifecycle events. Two Zoom event systems carry that set: Webhooks, and WebSockets, which provide identical events at lower latency. That description comes from the event-subscription guide of the Zoom plugin for Claude, in the GitHub repository anthropics/knowledge-work-plugins.